**`claude_code.internal_error` (Claude Code OpenTelemetry event)**

`claude_code.internal_error` is the event Claude Code logs through OpenTelemetry (OTel) when it catches an unexpected internal error. Besides the standard attributes, timestamp and sequence counter, it describes the failure with two fields. `error_name` holds the error class name, such as `"TypeError"` or `"SyntaxError"`. `error_code` holds a Node.js errno code such as `"ENOENT"`, and it appears only when the error carries one. The event never contains the error message or the stack trace. Sessions running against Amazon Bedrock, Google Cloud's Agent Platform or Microsoft Foundry, or with `DISABLE_ERROR_REPORTING` set, don't emit it.